A developer tuning her permission setup wants to know how many Claude Code turns end because something was denied, compared with turns she simply cancels. Counting `Esc` presses cannot tell her, because she uses that key in both situations.

The `reason` field of the `Interrupt` hook input separates them. `Interrupt` runs when an interrupt ends Claude's turn in the main conversation, and it requires Claude Code v2.1.335 or later. `reason` is `stop` when `Esc`, `Ctrl+C`, or a stop request arrives while Claude works. It is `permission_denied` when a denial ends the turn, and that includes pressing `Esc` at a permission prompt. It is `rewind` when she rewinds to an earlier message or edits her prompt after Claude declines it. Anything else that stops the turn is reported as `other`.

Logging `reason` and counting `permission_denied` against `stop` gives her the comparison.